**We spend a lot of time checking our product listings against rivals. Does the Helium 10 plugin for Claude have anything for that kind of work?**

It does. Three tools on the Helium 10 plugin's Claude marketplace page concern listings: `compare_listings`, `get_listing_details` and `get_listing_score`. For competitors there is `get_competitor_overview`, and for profiles there is `get_brand_seller_profiles`. Helium 10 names extracting insights from your listings as one of the things the plugin is for. The marketplace page gives the tool names without documenting what each returns or how a listing score is worked out. Using them depends on having an active Helium 10 Diamond plan, because lower-tier accounts are not supported.